**Is the API's prompt cache really tied to my laptop? Claude Code acts like it's per machine.**

The per-machine, per-directory scope comes from what Claude Code puts into its requests, such as auto memory paths and the working directory. The API cache underneath is broader than that.

Its boundaries are organizational. Caches are isolated between organizations, and on some providers they're also isolated between workspaces within an organization. Inside those boundaries, two requests share a cache only when three things match: the model, the speed, and the prefix, which is the start of the request compared exactly against recently processed content.

So requests from different organizations don't share a cache, and neither do two requests with identical prefixes sent to different models.